"Go ahead and delete the old logs," written by a coordinator agent to its subagent, is not treated as something the client asked for. In Claude Managed Agents (beta) multiagent sessions, a subagent's thread holds no client messages, and none of its contents, the coordinator's delegation included, qualify as client intent for the `auto` tool permission. Only what the client sends on the primary thread qualifies. Still, session text that is not intent remains readable by the server and can tip an `auto` decision, possibly toward allowing the call.